# Code review: changing parameters during a tool run

The change under review uses the beta tool runner of the Anthropic TypeScript SDK, a `BetaToolRunner` that runs a conversation and executes tool calls. `anthropic` is the client and `weatherTool` is a runnable tool defined elsewhere.

```ts
const runner = anthropic.beta.messages.toolRunner({
  model: 'claude-sonnet-5-6',
  max_tokens: 1000,
  messages: [{ role: 'user', content: 'Compare the weather in three cities.' }],
  tools: [weatherTool],
});

for await (const message of runner) {
  runner.setMessagesParams((prevParams) => ({
    ...prevParams,
    max_tokens: prevParams.max_tokens * 2,
    system: 'Answer briefly.',
  }));
}

const finalMessage = await runner.done();
```

**Blocking: the `system` change.** This runner was created without `thread: false`, so it holds the conversation in a message thread, which is the default. During a run of such a runner, neither `system` nor `tools` can change. Either set `system` once in the `toolRunner()` call, or add `thread: false` there. Be aware that `thread: false` makes the runner send the entire history with each request.

**Approved: the mutator form.** `setMessagesParams()` accepts a function from the previous parameters to the new ones, which suits a value derived from the old `max_tokens`. It also accepts an object directly, such as `{ ...runner.params, model: 'claude-haiku-5-5', max_tokens: 500 }`.

**Approved: the order of the loop and `done()`.** Consuming the iterator with `for await` and then awaiting `runner.done()` is the intended pattern. The method waits until the conversation completes and gives back the final message.

**Requested: error handling.** The promise from `done()` rejects when the run fails, and leaving the loop over a failed stream counts as a failed run. Wrap the loop and the `done()` call in `try`/`catch`. A retry can reuse the same runner: iterate it again, and the next `done()` call returns the promise for that new run.